The Plugins API in the Claude API, including its List Plugin Shares endpoint (`GET /v1/organizations/plugins/{plugin_id}/shares`), is available to Claude Enterprise organizations only. Two groups are explicitly excluded. Claude Platform (Claude Console) organizations cannot use it, and neither can organizations that have HIPAA readiness enabled. List Plugin Shares returns the shares that the owner of a member-owned Plugin has given.